**Our Slack bot is supposed to be brief, that's its whole personality. On Claude Opus 4.8 the open-ended questions produce essays. Do I have to change the prompt?**

Probably. Claude Opus 4.8 sets response length by its estimate of task complexity rather than a fixed verbosity, and open-ended analysis usually draws much longer answers. A product that depends on a certain style or verbosity of output might need prompt tuning as a result. To decrease verbosity, you could add an instruction like this one:

```text
Provide concise, focused responses. Skip non-essential context, and keep examples minimal.
```

Should a specific habit such as over-explaining persist, add further instructions aimed at it. Positive examples of suitably concise replies tend to work better than telling the model what not to do.